**Q: Billing is most of what my team does. Am I right that Meridian Connector for Xero can both raise and approve invoices? And is there anything for credits or recording payments?**

You are right about invoices. Meridian Connector for Xero, a listing in the Claude plugin marketplace for delegating client accounting work to Meridian Starter from Claude or Cowork, has separate tools named `create-invoice` and `approve-invoice`, along with `download-invoice-pdf`. For credit notes, its listed tools include `create-credit-note`, `approve-credit-note` and `allocate-credit-note`. For payments there is `create-payment`. Keep in mind that the firm chooses read-only or read-write ledger access for each Xero client that it authorizes and connects.